Rumors of layoffs are circulating at the insurance firm where Denise works. She already had Claude model her retirement, and now she wants to know what a forced pay cut in her late fifties would do to it.

She can simply describe the scenario in a follow-up prompt. Claude Opus 5.5 re-runs the entire analysis and traces how that single change ripples through income, taxes, withdrawal sequences and the long-term success rate, keeping the interactions intact instead of simplifying them away. A prompt of this shape works:

```
What if I lose my job at 57 and can only find work at $120K? How does that change the Roth conversion window?
```

The new results are still modeled from the documents and inputs Denise provided, so she should discuss any resulting strategy with a qualified financial professional before acting.